**Q: I'm pretty new to this, and I'd like people using my Claude Code plugin command to see what they're supposed to type after the command name. Is there a way to show that?**

Use the `argument-hint` field in the command's frontmatter, which is the YAML block at the top of its Markdown file. It holds hints about the command's arguments, and those hints are shown to the user. The example command in the example-plugin of anthropics/claude-plugins-official writes it like this:

```yaml
argument-hint: <required-arg> [optional-arg]
```

In that line, angle brackets mark the argument that is required, and square brackets mark the one that is optional.